Prize payouts on an esports tournament platform need an organizer's yes. The agent's scripts run where an API key is readable, and the developer assumes that only the organizer's screen can approve.

That assumption fails with the TypeScript reference custom tool loop for Claude Managed Agents. The first processed `user.tool_confirmation`, the allow-or-deny event for a call, sets that call's state whoever sent it, and later confirmations are ignored:

```typescript
if (!states.has(event.tool_use_id)) states.set(event.tool_use_id, event.result);
```

This lets another client or an earlier run of the process approve. It also lets a script approve its own call if it can use an API key, a Claude API access token or a self-hosted worker's cloud credentials. Those credentials belong out of the script's reach. Where that isn't possible, the client records the organizer's answer before sending it and runs an `ask` call only if that record allows it.